Catering orders are awkward to describe: an event contains courses, and each course has its own dish and serving details. A developer has Claude (`claude-opus-5-6`) fill in this layered structure, then call further functions to reserve staff and a van. One malformed step would derail the steps after it.

The project matches the cases for strict tool use, the Claude API feature that makes tool inputs follow a JSON Schema. It is the right choice when a developer needs to:

* validate tool parameters
* build agentic workflows
* ensure type-safe function calls
* handle complex tools with nested properties

The catering agent has all four needs. The developer adds `"strict": true` to each tool definition, next to `name`, `description` and `input_schema`. When the stop reason is `tool_use`, each call's `input` follows its schema. Only a subset of JSON Schema is supported.